Halfway through a Claude Academy course, a junior accountant hits a term he doesn't follow and starts hunting through earlier lessons. He also has no idea which course to take after this one.

Two features in Claude Academy cover these separate needs. For the confusing term he uses Ask Claude, which answers a question about what he is learning. Its answers are based on Academy lessons and come with links to courses, tutorials, and use cases. He opens it by clicking "Ask Claude" or pressing Ctrl+K on Windows (⌘K on Mac). For the next step he uses Chat with Claude, which suggests what to learn next.

His firm is on a Team plan, so both need the Claude in Academy organization setting to be on and an eligible seat. The same holds on Enterprise plans.